**Defaults for omitted members of `multiagent_20261001` when creating a Claude Managed Agents agent?**

Each member you leave out on create takes its default:

- `workflows`: enabled, so the agent can start background runs of many agents in phases.
- `subagents`: enabled, so the agent can delegate tasks to other agents.
- `advisor`: disabled, so there is no advisor model to consult.

In practice, a block that declares only a roster under `subagents` still has dynamic workflows on. Write `workflows: {"type": "disabled"}` if you don't want runs; otherwise set a session budget, since every agent in a run uses tokens. The type needs the `managed-agents-2026-04-01` beta header and isn't accepted on Amazon Bedrock.